**Which log levels does self-hosted Claude Managed Agents accept? `trace`? Also, is JSON the default output?**

There is no `trace` level, and the default output is plain text. Two settings are involved.

`logging.level` (`CMA_LOGGING__LEVEL`) names the lowest level that the server logs. It takes `debug`, `info`, `warn`, or `error`, and defaults to `info`.

`logging.format` (`CMA_LOGGING__FORMAT`) takes `text`, the default, or `json`.

For JSON output limited to warnings and errors, put this in the YAML settings file and restart the server:

```yaml
logging:
  format: json
  level: warn
```

If you also set either environment variable, it wins over the value in the file.